**Why MCP servers ask for base64 strings or local paths**

A user who is told in plain prose to supply a file as base64 text, or to give a local path, is seeing the workaround that Model Context Protocol (MCP) servers fall back on when they need a file. Such instructions push encoding work onto the person and make the UX inconsistent. Fixing that is the aim of the MCP File Uploads Working Group, whose charter, first dated 2026-04-23, recorded this as the state of things.